**My job runs for several hours. Did SEP-1686 give MCP servers a way to ping the client on state changes so it can stop polling?**

Not as part of its design. SEP-1686, the Model Context Protocol (MCP) tasks proposal created 2025-10-20, concentrated on client-driven polling, in which the client asks the server about a task using its task ID. Server-initiated push notifications for task state changes appeared only under future work. The proposal did recognize your situation, noting that such notifications would be particularly valuable for operations lasting hours or longer, where continuous polling becomes impractical. SEP-1686 is a historical record of the experimental `2025-11-25` tasks feature, so the current specification is the place to see what MCP supports now.